**nextflow-development skill: overview**

`nextflow-development` is a skill in the Bio-Research plugin, published in Anthropic's knowledge-work-plugins repository on GitHub. It runs three nf-core bioinformatics pipelines, rnaseq, sarek and atacseq, on RNA-seq, WGS/WES or ATAC-seq sequencing data. The input can be local FASTQ files or public datasets from GEO/SRA. According to its description, the skill triggers on mentions of nf-core, Nextflow, FASTQ analysis, variant calling, gene expression, differential expression, GEO reanalysis, GSE/GSM/SRR accessions, or samplesheet creation.